**`gateway.config.*` in the MCP tunnel Helm chart**

`gateway.config.*` is the block of Helm values that passes through to the proxy configuration file when Claude Platform MCP tunnels (research preview) are deployed with Anthropic's chart. Commonly adjusted fields include `upstream.allowed_ips`, `log_level` and `upstream.tls`, so the full value path is, for example, `gateway.config.upstream.allowed_ips`. Three proxy fields cannot be changed this way: `listen_addr`, `tls.cert_file` and `tls.key_file`. The chart always sets those itself, and any value given for them under `gateway.config` has no effect.